A trade study can come out upside down with every multiplication correct. If cost or mass, where lower is better, gets treated as a criterion where higher is better, the result is inverted without any visible sign, because the arithmetic still looks fine. To guard against this, the Claude for Manufacturing plugin's `trade-study-report` skill requires that each criterion's direction be stated explicitly and verified before the weighted totals are computed in Step 3.